# Diagnosing a Claude Desktop profile that a Mac doesn't apply as expected

When an MDM delivers a Claude Desktop configuration profile to a Mac, the in-app configuration window gives a quick signal. A managed source that sets any key other than app-behavior keys puts the managed configuration into effect, makes that window read-only, and causes the app to ignore local values in `configLibrary/`. If your profile sets such keys and the window can still be edited, or the settings aren't the ones you intended, pick the case that matches how the profile was made.

**You wrote the profile yourself.** Count the preference domains in the `com.apple.ManagedClient.preferences` payload. When that payload names more than one domain, macOS may apply a single domain and discard the others, and no error reports it. The fix is a dedicated payload for `com.anthropic.claudefordesktop`. Claude Code's preference domain counts as another domain and belongs in a different payload too.

**You exported the profile from Claude Desktop.** Read the `PayloadScope` value in the `.mobileconfig` file. It should be `System`, and the time to confirm this is before the upload to your MDM. Correct the value if it differs, then upload the file.

**The Mac has two Claude Desktop profiles.** A machine profile is installed for the whole computer, and a user profile is installed for one account. The supported layout is one machine profile per Mac containing the entire configuration. Compare the two, carry any keys that you still need from the user profile over to the machine profile, and remove the user profile afterward.